Each Friday, the studio manager at a furniture design firm works through designers who have hit their Claude ceiling and asked for more room. A developer is turning that ritual into a small review queue inside the firm's intranet.

On Claude Enterprise, those asks are spend limit increase requests, created when a member clicks **Request more usage** in claude.ai, and the Spend Limits API lets an admin work through them. The queue page calls `GET /v1/organizations/spend_limit_increase_requests` to list them, and the detail page calls `GET /v1/organizations/spend_limit_increase_requests/{id}` for a single one, so the manager has the context needed to decide.

The two buttons then send `POST /v1/organizations/spend_limit_increase_requests/{id}/approve` or `POST /v1/organizations/spend_limit_increase_requests/{id}/deny`. The intranet's Enterprise Admin API key needs `read:spend_limits` for the two `GET` calls and `write:spend_limits` for approving and denying.